**Q: My script joins `principal_id` from `design_project_member_added` events to our user table, since it's always a user ID. Some rows won't match. Why?**

It is a user ID only for one kind of member. On the `design_project_member_added` activity, which the Compliance API (`GET /v1/compliance/activities`) records when someone gains access to a Claude Design project, the meaning of `principal_id` depends on `principal_type`.

For "account" (a user), `principal_id` is a tagged user ID such as "user_01HX...". For "compartment" (a named access group), it is the group's identifier. For "trusted_service" (an authorized agent), it is the service's identifier. Branch on `principal_type` first, and join to your user table only when the value is "account".